**Q: Finance wants a number before we roll Claude out across Slack. How do I work out what Claude Tag will cost our team?**

Measure it with a pilot. Claude Tag, available on Team and Enterprise plans, bills channel work by usage from a balance that an Owner funds. Have an Owner set a spend limit first, which caps how much of that balance Claude Tag can use per billing period. Let people work with Claude, then open the usage page in your admin settings at https://claude.ai/admin-settings/usage/claude-tag. It breaks usage down per channel, so you can see what each piloting channel cost and bring those figures to finance.